**Worked example: a seven-slide proposal for a healthcare network, built with Claude**

A salesperson is pitching a patient engagement platform to Midwest Regional Health. From a description of content and design preferences, Claude can produce a full deck with slide layouts, data visualizations and consistent typography. She has Claude's Google Drive integration turned on and writes:

```
I'm putting together a proposal deck for Midwest Regional Health.
Search my Google Drive for documents with "Midwest Regional" in
the title, and pull our standard pricing sheet.

Include: executive summary, their challenges, our solution,
implementation approach, pricing, a case study from a similar
healthcare client, timeline and next steps. Keep the deck to
about seven slides.

Design: modern and approachable, appropriate for hospital
executives. Use premium typography (not default fonts) and our
brand colors. Size text conservatively so nothing gets cut off,
and verify that no elements overlap.
```

The prompt identifies the client and the source material, itemizes the slides, and fixes a rough length. Its last paragraph covers tone, fonts, color and two layout checks.

Claude finds the discovery notes, RFP response, competitive analysis and pricing sheet, then returns seven slides. The challenges slide lists fragmented patient communication, a 23% no-show rate and staff burnout from manual outreach. The case study features Northern Health Partners with a 34% improvement in appointment adherence.

She treats this version as a draft and expects to revise it a few times. Before anything reaches the client, she also compares the pricing slide and the 34% figure with the documents in Drive. Claude draws numbers from several files at once, so a price or statistic can come from an older version of one of them.